A document-export tool in Tomás's agent points at the files it produces instead of returning their contents. He wants his web app to list those files for the user, and he has been pulling addresses out of Claude's replies with regular expressions.

The TypeScript Agent SDK already delivers them as data. When an MCP (Model Context Protocol) tool's result contains a `resource_link` block, Claude Code turns it into an `SDKMcpResourceLink`, which stands for one file returned by reference. Tomás needs to check two places, and the field name is spelled differently in each. The list arrives as `resourceLinks` on `SDKUserMessage.tool_use_result`. When the call finished in the background, it arrives as `resource_links` on `SDKTaskNotificationMessage` instead. `SDKMcpResourceLink` requires Agent SDK v0.3.257 or later, so an older install has to be upgraded first.